Binder RMSD (root-mean-square deviation) to the design model is about 1–2 Å in solved de novo complexes, according to the binder-gauntlet thresholds reference. Gainza et al. (Nature 2023) reported 0.8 and 2.0 Å backbone RMSD for two binder co-crystals, Pacesa et al. (2025) 1.7 Å for the BindCraft BBF-14 complex, and Cao et al. (Nature 2022) 0.6–2.5 Å for five complexes. On the prediction side, AlphaFold2 with target template plus initial guess reproduced 5 of 5 previously solved minibinder complexes to about 1–2 Å (Bennett 2023).